**Q: I'm importing into Claude Desktop at work (third-party deployment), and one of the incoming Projects has the same name as a Project I already have. Am I stuck with two?**

No. Claude Desktop v1.44121.1 (2026-09-02) added a Duplicates step to the import wizard for third-party (3P) deployments. The step appears when an imported Project shares its name with one that you already have. It gives you the option to merge the imported sessions into your existing Project and remove the duplicate.

The wizard isn't the only place to do this. The Projects page offers the same merge, so you can also combine the two Projects from there.